Clients and companies get their own creation tools in Claude's connection to MyCase, 8am's legal practice management software: `create_client`, `create_client_note`, `create_company` and `create_company_note`. Custom fields are handled by `create_custom_field` and `create_custom_field_options`, and documents by `create_document` and `create_document_version`. Calls, events and expenses have `create_call`, `create_event` and `create_expense`. Each of these appears in the tool list of the 8am MyCase plugin in the Claude marketplace, whose record-adding features require the Advanced MyCase plan.